**Worked Example: An Audit Committee Draft with Gaps**

Suppose a corporate secretary uses the board-minutes skill, part of Anthropic's corporate-legal plugin in the GitHub repository anthropics/claude-for-legal, to draft minutes for an audit committee meeting. She provides slides for two agenda items and only a title for the third.

The skill was not in the room. It does not attend meetings or capture discussion in real time, so its draft rests on the meeting materials and on attorney input. For the third item it has nothing to summarize, and its instructions call for stand-in text:

```
[PLACEHOLDER — summarize discussion here]
```

Claude is told to flag every section like this one, since the minutes are not accurate until the attorney supplies the content.

Two questions on the review checklist that follows the draft matter for this meeting. The first asks whether any executive sessions were held. The committee did hold one, so a separate executive session note must be added. The second asks whether any conflicts of interest were disclosed. One director disclosed a conflict and recused himself, so the recusal is to be noted.

The draft carries a final pre-adoption note, which is stripped out before the minutes are adopted:

> This is a draft for attorney review, not adopted minutes. Adopted minutes are the official record of board action and carry legal consequences — a licensed attorney reviews, edits, and takes professional responsibility before adoption. Do not adopt this draft unreviewed.